**Q: The customer just sent a new drawing revision. I already approved the design at Gate 3 in rfq-to-quote, so that approval carries over, doesn't it?**

It doesn't. In the rfq-to-quote skill of the Claude for Manufacturing plugin, Gate 3 is where the estimator confirms the internal estimating model, tolerance reading, datum assumptions and operation list. Your earlier yes covered the previous revision and nothing else. A revised drawing re-runs step 7, the design step, for every line the revision touches. Each of those lines gets a new model, a new geometry estimate and a new Gate 3. Hours and price for them follow from your new confirmation.